Switching folders before every test run has become a chore for Lena, who looks after several Claude Code plugins for a logistics firm. Sometimes she wants to score one scenario, and sometimes a plugin that is already installed.

`claude plugin eval` (Claude Code v2.1.269 or later) runs a plugin's test cases and accepts an optional `target`, which defaults to the current directory. The target can be:

* a plugin directory
* a single `prompt.md` or `case.yaml` file
* an installed plugin, written as `name` or `name@marketplace`
* `name@skills-dir`
* `name@inline`, for a plugin folder loaded with `--plugin-dir`

The `name@inline` form needs Claude Code v2.1.349 or later. To score an installed plugin from anywhere, Lena types:

```bash
claude plugin eval formatter@my-marketplace
```